**Q: I thought a Claude Agent SDK failure just showed up as an error result message. Why did my script crash right after one?**

A single-shot `query()` does both: it yields the error result and then throws in TypeScript, or raises in Python. Put the message loop inside try/catch, or try/except in Python:

```typescript
let sessionId: string | undefined;
try {
  for await (const message of query({
    prompt: "List the TypeScript files under src/",
  })) {
    if (message.type === "result") {
      sessionId = message.session_id;
    }
  }
} catch (error) {
  console.error(`Session ended with an error: ${error}`);
}
```

When the failure was an error result, the loop saved the session ID before the exception arrived. Connection failures and process failures are different: they produce no result message, so `sessionId` stays undefined.